**Network loss before the first response finishes**

Can a client pick up a Claude turn with a token if its network connection fails partway through the turn's opening request? It can't. Tokens for resuming are sent as a response ends, so an opening request that is cut off has yielded none. The developer turns to the error recovery procedure for streaming messages instead. This is a boundary of Resumable Messages, the Claude Platform beta feature.